`params.add_message(message)` puts Claude's reply onto the conversation in the beta Anthropic Rust SDK for the Claude API, and a second chained call adds the next user turn. Here `params` is the earlier `MessageCreateParams` and `message` is the response it produced:

```rust
params.add_message(message).add_message(MessageParam::user("And its population?"))
```

Three kinds of reply should not be added: an empty one, a refused one, and one that was cut off in a tool call.